**Implementation sketch (Python): triggering the slow-command reminder for Claude Opus 5.6**

Tests, builds and scripts can take up much of a Claude Opus 5.6 agent's time. Anthropic's remedy for applications that call the Claude API directly is a reminder, sent as a system message whenever a command runs longer than 15 seconds and no more than once a minute. The trigger is plain application logic:

```python
def should_remind(command_seconds, seconds_since_last_reminder):
    if command_seconds <= 15:
        return False
    return seconds_since_last_reminder is None or seconds_since_last_reminder >= 60
```

When it returns `True`, send the reminder, whose first words are "One of your commands was slow. From now on, make slow commands finish sooner." Do not prune earlier reminders; each one remains in the conversation history.

The timer is worth building. In Anthropic's testing, the system message version shortened average time by about 15 percent, with similar quality and slightly higher cost. Putting the text in the system prompt saved only about 8 percent.

The speedup is meant to come from two habits. The reminder says, "Split slow commands, such as test suites, into parts that don't depend on each other and run them at the same time in one tool call." It also asks that scripts written to check or measure something finish in about a minute, unless a reliable answer takes a longer run. Coverage is supposed to stay whole: the model is told to run every test and check it normally would, at the same frequency, slow ones included. The reminder rules out any time saving that could overload the computer, damage the user's project, or make results less reliable.